**Q: I passed a teammate's claude.ai user ID to `claude_tag_user_ids[]` and got nothing back. They use Claude in Slack every day, so what did I do wrong?**

That filter expects a different identifier. On the Claude API's beta endpoint `GET /v1/organizations/analytics/cost`, `claude_tag_user_ids[]` takes Slack user IDs, such as `U0123ABCDEF`, not claude.ai user IDs.

```
GET /v1/organizations/analytics/cost?starting_at=2026-03-01T00:00:00Z&claude_tag_user_ids[]=U0123ABCDEF
```

The filter covers only Claude Tag (Claude in Slack) usage attributed to the listed Slack users. Two kinds of usage never match: usage that is not Claude Tag, and Claude Tag usage that is not attributed to a single user.